Three choices go to the owner if Canva rate-limits a session for the second time: cut to one candidate design for each remaining post, pause and resume in an hour when quota refills, or stop generating and write captions with the designs already made. Claude halts the run and first reports what has been generated and what remains. `okonkwo-campaign.md`, the worked example for the social-content-engine skill in Anthropic's small-business plugin, describes this as what would have happened on a repeat error.